**Q: In MCP, who sends requests to whom? And what happens if my server needs something back from the client?**

In the Model Context Protocol (MCP), version `2026-07-28`, clients send requests and servers respond to them. When a message needs no response, a notification can be used; a server telling subscribed clients that its available tools have changed is one example.

A server that needs input from the client can request it through the Multi Round-Trip Requests pattern. Elicitation, the client primitive that lets a server ask the user for more information or for confirmation of an action, is delivered through that pattern. All of these messages rest on JSON-RPC 2.0, the RPC protocol underlying MCP.